Swapping in a different agent for a trivia app's daily question-writing job fails with a 400 error. The developer is puzzled, since the only thing touched was the agent, and the job had been running fine.

The job is a scheduled deployment in Claude Managed Agents (beta) with async tools turned on through this setting:

```json
{ "async_tools": { "type": "enabled" } }
```

The Deployments API checks the agent's models at two moments: when async tools are switched on for a deployment, and when the agent is changed while they are on. If any of those models doesn't support async tools, the request is refused with a 400 error.

The developer can choose an agent whose models support async tools, or first set `async_tools` to `{"type": "disabled"}` and then change the agent. Sending `null` is not a way to disable them, because it also returns a 400 error.